A finding reported earlier that is missing from a new scan is not automatically counted as fixed by the Claude Security plugin's ci-review skill for Claude Code. Each `previous_findings` entry whose `claudeSecurityPluginFindingId` and `line` have no match in `CLAUDE-SECURITY-RESULTS.jsonl` is checked by opening the file with the Read tool, not a shell command. A flaw read to be gone earns `fixed`; one still there, or impossible to judge, gets `not_reassessed`. The id, line, status and a one-sentence note for each entry read go into a JSON array named `CLAUDE-SECURITY-PREVIOUS.json`.